Linking one HubSpot CRM record to another, such as a deal to a contact, takes an idempotent `PUT` whose body is an array of objects carrying `associationCategory` and `associationTypeId`. Checking which records are already linked, and with which types, takes a `GET` with the optional parameters `limit` and `after`. Both calls belong to HubSpot's v4 associations API, as documented by the HubSpot plugin for @claude in Anthropic's `claude-tag-plugins` repository.

```
# associate two records (idempotent)
PUT /crm/v4/objects/{from}/{fromId}/associations/{to}/{toId}
Body: [{associationCategory, associationTypeId}]

# list associated record IDs and types
GET /crm/v4/objects/{from}/{id}/associations/{to}
```